The header value `interleaved-thinking-2025-05-14` turns up in Messages API requests for exactly two models, Claude Opus 4.5 and Claude Haiku 4.5, which require it for interleaved thinking (reasoning between tool calls). The feature has no other beta header. On these two models the header works only together with extended thinking, which is deprecated.